**Q: I take it `routing_accuracy.jsonl` shouldn't be used to compare the old and new designs in the single-agent-loop-kit support-desk example. Correct?**

Correct. The plan from the 2026-10-08 audit in anthropics/single-agent-loop-kit says to leave `evals/routing_accuracy.jsonl` as is while the router exists, but not to use it to compare designs.

The file has 8 inputs and checks only which subagent is picked first. It has no runner. As subagents are folded into a single main agent, the check loses its basis: in the plan's words, it "stops meaning anything once there is nothing to route to". The agreed main metric was golden task completion instead, from `evals/golden.jsonl` with `evals/run_eval.py`.